**Rate limits: attempts that ran, declined or were blocked**

Rate limits under server-side fallback, the Claude API beta that retries refused requests on another model, are tallied attempt by attempt. Every attempt that runs counts against the limits of its own model, and an attempt that ended in a refusal is no exception. An attempt that a rate limit blocks is handled differently: it uses no tokens and counts as one request.